Skiers ask a resort's chatbot about the morning's trail-grooming sheet, which is stale by the next day. The C# developer wants each sheet sent to Claude to lapse after 24 hours, and wants the exact cutoff so that the app stops offering questions about it.

An expiry on a Claude Files API upload covers both. In the Anthropic C# SDK, `ExpiresInSeconds = 86400` goes beside `File` in the `FileUploadParams`, and the returned `FileMetadata` reports the moment in `ExpiresAt`.

```csharp
FileMetadata temporary = await client.Files.Upload(new FileUploadParams
{
    File = new BinaryContent
    {
        Stream = File.OpenRead("doc.pdf"),
        FileName = "doc.pdf",
        ContentType = new("application/pdf"),
    },
    ExpiresInSeconds = 86400,
});
Console.WriteLine($"{temporary.ID} {temporary.ExpiresAt}");
```

The countdown starts at upload, accepts 3,600 to 7,776,000 seconds and is fixed once set. Messages that reference the file after it expires fail, and expiry doesn't guarantee deletion. `client.Files` needs SDK 12.41.0 or later and no beta header.